A payroll software vendor has just imported an existing workspace and service account into Terraform. Other resources in the same project were created by an earlier build of the provider. The infrastructure lead wonders whether someone must go through every block and add a guard against accidental removal.

For resources that have the `deletion_protection` argument, the Anthropic Terraform provider supplies that guard by default. The argument defaults to `true`, and the default also applies to a resource that you import or that an earlier provider build created. While it is on, the provider stops with an error instead of destroying or replacing the resource.

Resources such as `anthropic_workspace`, `anthropic_service_account`, `anthropic_federation_rule`, and `anthropic_skill` have the argument, so the imported workspace and service account are protected with no edit. To check another type, the lead looks at its Terraform Registry page, which shows the argument.